Two secrets arrive in a ticket for the developer of a concert-seating assistant. One is a Developer API key for local experiments, and the other is an access token issued through Workload Identity Federation. She wants to hand each to the client in code and is unsure whether they go in the same place.

The Anthropic Java SDK client builder has a separate method for each kind. A Developer API key goes to `apiKey()`:

```java
AnthropicClient client = AnthropicOkHttpClient.builder()
    .apiKey("my-anthropic-api-key")
    .build();
```

An access token, such as one that federation issues, goes to `authToken()`:

```java
AnthropicClient client = AnthropicOkHttpClient.builder()
    .authToken(accessToken)
    .build();
```

Here `accessToken` is the string that her program holds. Passing a credential by hand is a choice, since `fromEnv()` can locate one from Workload Identity Federation or a CLI sign-in. A client left with no credential gets a 401 error from the API.